A work item's secret and `ANTHROPIC_ENVIRONMENT_KEY` are both credentials for workers on a self-hosted Claude Managed Agents server, and they differ in reach. The server honors the environment key for every session in the environment. It honors the secret for a single session only. A production container runs one session and needs access to that session alone, so it receives the work item's secret. Don't pass the environment key into it.